A training coordinator has to write a short all-staff email telling employees what they personally must do now that the agency is leaving Claude for Government Web. Her first draft runs to two pages.

The user's part is three steps. First, each person installs Claude Desktop or receives it from the IT team. Second, they choose **Sign in with your organization**. Third, and optionally, they run the Claude for Government Web import to copy their own conversations and projects from the web app, once Claude Desktop is up to date. Someone with nothing to keep can skip the third step. If an employee sees the regular claude.ai sign-in, the device doesn't yet have the managed settings from IT that connect the app to Claude for Government.